**Q: context editing, Claude Python SDK. What string do I pass and which method takes it?**

Pass `context-management-2025-06-27`, which is the name of the Claude API's context editing beta. It goes in the `betas` list of `client.beta.messages.create`:

```python
client = Anthropic()

response = client.beta.messages.create(
    model="claude-opus-5-6",
    max_tokens=1024,
    messages=[{"role": "user", "content": "Hello, Claude"}],
    betas=["context-management-2025-06-27"],
)

print(response.content)
```

The name says "context-management", although the feature is called context editing. The Python SDK turns the `betas` list into the `anthropic-beta` header, and the reply from `claude-opus-5-6` is in `response.content`. As a beta, the feature is experimental and may change with notice, be deprecated or be removed.